An IT administrator at an architecture firm has been asking each team lead to count, by hand, the Cowork sessions that staff run in the cloud. The tallies come in late and never agree.

The Compliance API in the Claude API can supply that inventory. Its List remote sessions endpoint returns remote sessions, meaning Cowork sessions that run in Anthropic-managed cloud environments, across the organizations that the API key may read. The request is a `GET` to `/v1/compliance/apps/sessions/remote`. It takes the `anthropic-version` header, and the `x-api-key` header is optional:

```http
GET /v1/compliance/apps/sessions/remote
anthropic-version: <version>
x-api-key: <key>
```

Sessions come back in the response's `data` array. The key sets the reach of the list, so an organization that the key may not read contributes nothing to the count.